**I added `mcp-client-2026-11-21` to my betas and left the old `mcp-client-2025-11-20` in for backward compatibility. Now I get a 400. Why?**

The combination itself causes the error. A Messages API request that sends `mcp-client-2026-11-21` together with any other `mcp-client` header is rejected with a 400. Each of these headers turns on a different version of the MCP connector, the beta feature that links Claude to remote Model Context Protocol servers, and a request should carry only one of them.

Remove the older name. In the Python SDK, the argument to `client.beta.messages.create` becomes:

```python
betas=["mcp-client-2026-11-21"]
```

If you send the `anthropic-beta` HTTP header yourself, make the same edit there. Beta names for features other than the MCP connector can stay.